A request without a project is what an Amazon Bedrock platform sends wherever the Claude Platform pages on Enterprise Frontier Safeguards (EFS) call for a workspace without EFS. The platform, a company serving Claude to its own end customers, includes the customer's user profile ID and no project ID. Amazon stores and reviews such requests when they are retained. The same behavior is a risk for customers who do use EFS, because a request naming no project can be served without EFS and with no error.